Bundle instructions in the Claude Tag API are separate from a Slack channel's or workspace's instructions. They never appear in channel or workspace settings, even in a read of what applies in a channel. The accepted values differ too: text with no visible character clears a channel's or workspace's instructions, while non-empty text of that kind gets `400` for a Bundle unless it is identical to the stored instructions. The API is in beta for Claude Enterprise organizations only.